Imagine a travel app that drafts itineraries with Claude, and a developer who cannot tell which level of token spend the task deserves. The question can be settled by experiment: submit an identical itinerary request at every available level, note the tokens and seconds each call takes, and compare them. Anthropic calls this procedure a sweep, and the Claude API setting it varies is effort. Since individual runs differ, repeating the test with many prompts and comparing averages gives a sounder basis for the choice.